**Resending a tag a project already has**

Suppose a script sends a project the same tag value that it already carries. In the Claude Admin API's project tags beta, sending that value always succeeds and leaves the tag as it was, whether the key and value are active or archived. The script will also still see such tags when it reads the project. Both behaviors fit how archiving works for tag keys and values: it modifies no project, and tags assigned earlier remain.